An Organization Admin in the Claude Console is the person who can set up Enterprise Frontier Safeguards (EFS), which is in beta on Claude Platform. This admin obtains access by accepting the EFS terms on behalf of the organization. The same acceptance makes it possible for an Organization Admin to turn off Anthropic Human Review. One case needs no acceptance at all: when the Anthropic account team has already given the organization access, the admin skips that step.